`DELETE /v1/files/{file_id}` removes a file from the Claude Files API, and a deleted file cannot be recovered. Files persist until this endpoint is called or until they reach `expires_at`, their expiration timestamp. Shortly after deletion, the file becomes inaccessible through the API, although it may persist in active Messages API calls and associated tool uses. Files that users delete are deleted in accordance with Anthropic's data retention policy.